**Fix it, then show the cases again**

"These are close, except nothing covers questions asked in Spanish." An owner who reviews test inputs for a Claude-powered support bot and replies this way has named a gap. Adding the Spanish cases is only half of the response, because the owner has not yet seen the set that would actually be used. The enlarged set goes back for a second look. Until a clean yes arrives, the reply remains a "mostly, but...", and the input sign-off for the eval is still open.